**Troubleshooting an identity provider switch in Claude or Claude Console**

These entries cover Claude and Claude Console organizations that already had single sign-on (SSO) and are moving to a new identity provider (IdP). SCIM is the directory sync through which an IdP manages users.

**People are blocked from signing in after the old connection is deleted.**
Check "Require SSO for Claude" and "Require SSO for Console." If they are on when the SSO connection is deleted, people can be blocked from signing in until the change takes effect. Both should be turned off before the deletion.

**It is unclear whether the old SSO connection is gone.**
Refresh the "Identity and access" page and look at the button. A successful deletion changes it from "Manage SSO" to "Setup SSO."

**Some users have duplicate accounts.**
Compare the SSO and SCIM email attribute in the new IdP with the value used in the previous one. Duplicates are provisioned when the addresses are not an exact match, which is why every user's attribute should be checked before the migration begins.

**Users seem to be missing or in the wrong groups.**
If the organization syncs with SCIM, click "Manage SCIM" to see which users have synced to the directory and which groups they are associated with. Setup of the new IdP should include JIT or SCIM, with group mappings enabled if needed, so that all users are assigned the correct groups for every connected Claude or Console organization.

**SSO is no longer enforced.**
This is expected. Require SSO remains off after the switch until an administrator turns it on. Test the new connection, then re-enable it.